**Don't assume every project session is `claude_projects`**

A handler that rejects anything except `claude_projects` will discard valid entries from a project's remote session listing in the Claude Enterprise Compliance API. Most sessions brought over from a classic project arrive with their original `product_surface`, such as `cowork_remote`. Scheduled task runs that have a separate session, which can be included when started on or after November 24, 2026, keep theirs as well; a Claude Code scheduled task run shows `null`. These come, together with runs held in the project conversation or a thread, from the `project_ids[]` filter.